The Perplexity Computer plugin for Claude, which hands Claude dashboards to Perplexity Computer to be rebuilt in a new thread, bills its usage against the user's Perplexity account credits. Its Claude marketplace listing states the rule in one sentence: "Usage is billed against your Perplexity account credits."